Mapping a repository, modernizing legacy code, and turning a ticket into a pull request that changes many files are engineering jobs at an investment firm. Anthropic's guide "The AI investment firm" names Claude Code as the tool for all three. Engineers work with it in the firm's own codebase, and they can do so from Slack, the browser, a code editor, or the terminal.